Felix wants his terminal login to a remote Model Context Protocol (MCP) server to return to a different address than the default. He tries his workstation's office network address and gets an error, then hunts for a switch to force it.

The MCP Inspector's command-line client (CLI) and terminal interface (TUI) let him override the OAuth callback URL with the `--callback-url` flag or the `MCP_OAUTH_CALLBACK_URL` environment variable. The URL must bind a loopback host, though: `localhost`, `127.0.0.0/8`, or `[::1]`. The listener receives the authorization code over plaintext `http`, so a non-loopback host is rejected with an error, and no flag overrides that. Changing the port on a loopback host works:

```bash
export MCP_OAUTH_CALLBACK_URL=http://127.0.0.1:6300/oauth/callback
```

If his identity provider requires pre-registered redirect URIs, Felix has to register this new URL exactly as written.